Sofia, an operations manager, signed in to the connectors bundled with her weekly-report plugin and everything worked. She gave the plugin to her deputy, who turned it on and found that the connectors weren't signed in. The deputy asked whether Sofia's access was supposed to carry over.

It doesn't. When a Claude plugin goes to someone through **Share** on a Team or Enterprise plan, the sharer's connector sign-ins aren't shared. Each recipient adds or connects the plugin's connectors with their own account.

So the deputy's next step is to add or connect those connectors and sign in as himself. Anyone else Sofia adds to the share does the same. On an Enterprise plan, a plugin with connectors also arrives turned off, as anything shared on a Team plan does, so each recipient turns it on as well.